Correct-looking lines in Claude Code's `/status` menu don't finish the check of an LLM gateway connection, because a message to Claude can still fail. (The gateway is a proxy that your organization runs in front of the model provider.) Confirmation comes from an ordinary, error-free reply. To get one, exit the menu and submit a prompt of any kind as a test message.